"Best Practices for Advanced Hooks" is a list of eight recommendations in the advanced reference of the hook-development skill, part of the plugin-dev plugin for Claude Code:

1. Keep hooks independent, without relying on execution order.
2. Set timeouts appropriate to each hook type.
3. Handle errors gracefully and give clear messages.
4. Explain advanced patterns in the README.
5. Test thoroughly, covering edge cases and failure modes.
6. Track hook execution time.
7. Keep hook configs in version control.
8. Provide escape hatches so users can bypass hooks when needed.